After hearing at a meetup that her coding assistant can connect to outside services, a computer science student wants to try it on a class project. She has two questions: where the instructions are, and how to find services worth connecting first.

Anthropic named two starting points when it announced remote MCP server support in Claude Code on June 18, 2025. Remote MCP servers let Claude Code reach tools and data sources without the user managing local servers. For getting started, Anthropic points users to its documentation. For finding something to connect, it points to its MCP directory, which lists recommended servers. The student can read the documentation to learn the steps and then explore the directory to choose a server.